**Tying a new storage destination to a single customer in the Console**

Reserving a bucket for one customer takes two selections in the Claude Console: a checkbox and that customer's user profile. Skipping the profile risks other customers' data landing in the bucket. The checkbox reads **Use this storage destination exclusively for one of your customers**, and when it doesn't show up, the right move is to cancel and register through the Admin API. For Enterprise Frontier Safeguards (EFS), you reach it from the Data retention page with **Organization** selected, under **Storage destinations**, through **Connect storage**.